Koen owns a real estate agency and is considering letting his assistants look up and update records through Claude. He asks whether anything tells Claude how work in his CRM should be done when a contact is edited or an appointment is checked.

His CRM is Omnicasa, and the Omnicasa plugin for Claude includes a skill called `omnicasa-basics` that addresses the question. It sets out house rules for working in Omnicasa, a real estate CRM, with the omnicasa tools.

Its scope is broad. The skill is meant for use whenever a task reads or changes Omnicasa properties, contacts, agenda, tasks, documents or messages. Reading counts as well as changing, so an assistant checking the agenda falls within it just as one editing a contact does. Koen gets the skill by adding the Omnicasa plugin to Claude, where it comes alongside `daily-briefing` and `listing-texts`.